`third_party/Pinecone/rag_using_pinecone.ipynb` is the RAG cookbook notebook that the Claude Cookbooks embeddings guide links to after its brief Voyage AI search example. The guide recommends it to readers looking for a detailed set of cookbooks on how to do RAG with embeddings, and it notes that vector databases are among the topics included.